**Q: I have a Stop hook in Claude Code whose text is just an instruction telling Claude to keep going when the build fails. Did any release change how that kind of hook is handled?**

Yes, Claude Code 2.1.294 did. It improved how `prompt` hooks on the Stop and SubagentStop events are judged when they are written as instructions. The changelog gives this example of such wording:

```
Carry on if the build is broken
```

According to the changelog, the result is that Claude is less likely to stop early. It says "less likely", so the change lowers the chance of an early stop and does not promise to rule one out. This improvement was the only item listed for version 2.1.294.